**Found my skill in `.trash`. How do I get it back?**

*It's a personal Claude Code skill called `deploy`, sitting in a folder with a timestamp for a name.*

Move the skill's folder out of that timestamped folder and back into `~/.claude/skills/`, the directory that holds personal skills. With your actual timestamped folder name substituted for `TIMESTAMPED_FOLDER`, the command is:

```bash
mv ~/.claude/skills/.trash/TIMESTAMPED_FOLDER/deploy ~/.claude/skills/
```

Repeat that for each skill you want to recover. There is a time limit: the move must be made before Claude Code deletes the trashed folder, so don't treat `~/.claude/skills/.trash/` as a permanent backup.